**My failure-path tests are slow and hit the mock server three times**

*I simulate a 429 for the Anthropic TypeScript SDK and expect one request. I never enabled retries.*

You didn't have to, because they're on by default. `maxRetries` starts at 2, giving each request three attempts in total. The SDK retries connection errors, timeouts, 408, 409 and 429 responses, and 5xx server errors, so your simulated 429 qualifies.

Build the test client with retries disabled for all requests. A single call can still use a different count through its second argument:

```typescript
import Anthropic from "@anthropic-ai/sdk";

const client = new Anthropic({ maxRetries: 0 });

await client.messages.create(
  {
    max_tokens: 1024,
    messages: [{ role: "user", content: "Ping" }],
    model: "claude-opus-5-6"
  },
  { maxRetries: 5 }
);
```